**Getting a reviewer to look at its old notes and write new ones**

Every Monday, Tomás, a mobile developer, retypes the same corrections for his pull request reviewer in Claude Code. He wants it to recall earlier reviews and record today's lessons.

His reviewer is a Claude Code subagent named `code-reviewer` with persistent memory, a directory enabled by the `memory` frontmatter field that lasts across conversations. To have it read that memory, Tomás @-mentions the subagent and asks it to consult the memory before starting work:

```
@agent-code-reviewer Review this PR, and check your memory for patterns you've seen before.
```

For saving, he puts the request in the prompt that starts the task:

```
@agent-code-reviewer Review this PR, then save what you learned to your memory.
```

Both prompts depend on auto memory being on. If `autoMemoryEnabled` or `CLAUDE_CODE_DISABLE_AUTO_MEMORY` turns it off, the `memory` field has no effect.